**Message reads depend on two organization-level conditions**

Message reads in the Safety Cases API, which are requests to read flagged messages, rely on two conditions. Anthropic must have turned them on for your organization, and the organization must still have Anthropic's approval to turn off Anthropic Human Review. When every read returns 404, check your requests against the limits on message reads and try again later. If the 404 errors go on, raise both possible causes with your Anthropic account team.